**Q: I figured a drug competitive map would be mostly bullet points so it's easy to skim. Is that how the asset-comps skill in anthropics/life-sciences has Claude write it?**

No. The synthesis phase of asset-comps tells Claude to write paragraphs under headings, with tables for figures read side by side. Its reasoning is that a paragraph can say why one fact matters for the next, and a stack of bullets can't.

Paragraphs, with no lists, carry the analysis: the bottom line, the standard of care, competitive dynamics, and each Level 1 or 2 competitor apart from minor standard-of-care drugs. (The skill sorts competitors into Levels 1 to 4.) Tables carry comparisons across drugs on stage, efficacy, safety, dosing and timing, and each figure in a cell has its own source link.